**I divided the day by our request count and the mean gap came out longer than the Claude prompt cache TTL. So caching is pointless for us?**

That conclusion doesn't follow, because an average gap ignores burstiness. Picture traffic that arrives in tight clusters separated by hours of silence: the mean gap is long, yet most requests land soon after another one and would hit the cache. Two methods estimate Claude API cache hit rate better. With timestamps, run a TTL walk: sort them and count a hit whenever the gap to the previous request is at most the TTL (time to live), since reads refresh the entry. With only aggregate volume, use the Poisson approximation `1 - e^(-lambda·TTL)`, where lambda is requests per second.